The `user_profile_ids[]` filter of `GET /v1/organizations/external_storage` gives an empty entry a special meaning. This Claude Admin API endpoint lists registered buckets, called External Storage, for Enterprise Frontier Safeguards (EFS). A customer's user profile ID in the filter selects that customer's buckets, while an empty entry matches the storage that you hold yourself.